**Q: New to the Claude Agent SDK in Python. What do I import to follow Claude's todo list, and how do I loop over what comes back?**

A todo tracker needs six names from `claude_agent_sdk`, plus `asyncio` to run it:

```python
import asyncio

from claude_agent_sdk import (
    query,
    ClaudeAgentOptions,
    AssistantMessage,
    UserMessage,
    ToolUseBlock,
    ToolResultBlock,
)

async def main():
    async for message in query(
        prompt="Build a complete authentication system with todos",
        options=ClaudeAgentOptions(env={"CLAUDE_CODE_ENABLE_TODO_TOOLS": "1"}),
    ):
        ...

asyncio.run(main())
```

`query` produces the message stream, which you iterate with `async for`, and `ClaudeAgentOptions` configures the session. The other four are for `isinstance` checks: `AssistantMessage` carries `ToolUseBlock` tool calls such as `TaskCreate`, and `UserMessage` carries `ToolResultBlock` results. The `env` entry turns on the task-tracking tools for models that don't get them by default.